Marta signs in to Claude Code with the same account she uses on claude.ai, and the connectors she added there keep appearing in her terminal and VS Code sessions. She only wants her hand-configured servers while coding. Connectors are remote MCP (Model Context Protocol) servers added in claude.ai, and in terminal, VS Code, JetBrains and Agent SDK sessions Claude Code fetches them itself. The `disableClaudeAiConnectors` setting turns those fetched connectors off, and it works in any settings scope:

```json
{
  "disableClaudeAiConnectors": true
}
```

The setting has a boundary. In a cloud session, the cloud host passes connectors in, and those stay on even when `disableClaudeAiConnectors` is `true`. In the desktop app's local and SSH sessions, only managed settings can apply it, on Claude Desktop v6.6395.0 or later.